**The `Text` element in Claude Code mods**

`Text` draws a string, passed in `children`, with the styles that a Claude Code mod gives it as props. Six styles are switched on with `true`: `bold`, `italic`, `underline`, `strikethrough`, `dimColor` and `inverse`. Two more take a color value: `color` and `backgroundColor`. These JavaScript calls show both kinds:

```javascript
Text({ underline: true, children: ['underline'] })
Text({ color: 'red', children: ['text'] })
Text({ backgroundColor: 'blue', children: ['text'] })
```